**Q: We don't use Ironclad. How do I point Renewal Watcher at wherever our signed agreements are?**

The Renewal Watcher template in anthropics/claude-for-legal defaults to `IRONCLAD_MCP_URL`, and the change depends on where the agreements live.

For iManage, set `IMANAGE_MCP_URL` and flip `imanage` to this setting in both `agent.yaml` and `subagents/repo-reader.yaml`:

```yaml
default_config: { enabled: true }
```

For a Google Drive folder, rely on the `gdrive` connector and the fallback search path of `repo-reader`, the worker that reads the contracts.

For a CLM (contract lifecycle management system) without a public MCP (Model Context Protocol) server, wire a custom connector and update the MCP server block. The template's README names Agiloft and Conga as CLMs in that group.